A proxy that receives a request for `claude-opus-5-6` may need to know which rate limit group the request counts against. Each `model_group` entry from the Rate Limits API enumerates its model IDs and aliases, so a membership test finds the group. Other group types return `null` there, which the Python SDK code below skips.

```python
client = anthropic.Anthropic()

for entry in client.organization.rate_limits.list():
    if entry.models and "claude-opus-5-6" in entry.models:
        print(entry.group.type, entry.models)
```

The field doing the work is `models`.